Liability caps, indemnity direction, approval thresholds, risk appetite, and standard and fallback terms all shift depending on whether a company is selling or buying. For that reason the Commercial Counsel plugin asks during setup whether to build positions for the sales side (the company as vendor, usually its own paper), the purchasing side (the company as customer, usually the vendor's paper), or both. The question comes from the `cold-start-interview` skill of `commercial-legal` in Anthropic's anthropics/claude-for-legal, which states that the review skills "never apply a sales-side position to a purchasing-side contract or vice versa."